The Legal Builder Hub `customize` skill, from Anthropic's claude-for-legal repository, gives Claude a fixed sequence for making a profile change: show the current value, ask for the new value, explain what changes downstream, confirm, and then write the result to the config. One of its guardrails limits Claude to one change at a time and tells it not to re-ask the whole setup interview.